**A teammate says a Claude Tag block entry with every port and every method also covers `http://` URLs. True?**

No. However broad its match fields are, a block entry (a Bundle domain entry whose action is `{"type": "block"}`) acts only on requests that go through Agent Proxy. In an Anthropic-hosted environment, plain HTTP requests are decided by the environment's network access setting, and so are pages that Claude opens with its fetch tool. Both can still reach the host that you blocked if the environment permits it.

Closing the gap takes two controls together: keep the block entry, and use an environment that doesn't allow the host. The Claude Tag API that manages these entries is in beta for Claude Enterprise organizations only.